**Off-by-one bug: I subtract 1 from every start position in Claude's citations, and my text highlights are shifted. Why?**

The Claude API doesn't use one counting base for all citation formats, so a blanket subtraction breaks two of them. PDF citations use page numbers that are 1-indexed: `start_page_number` is 1 for the first page. Plain text citations use character indices that are 0-indexed: `start_char_index` is 0 for the first character. Custom content citations, which point to text blocks you supplied yourself, use 0-indexed block indices: `start_block_index` is 0 for the first block. Subtract 1 only when you map a PDF page number onto a zero-based list of pages, and leave character and block indices unchanged. In all three formats the end value is exclusive.